**Questions and Answers: Agent Practices at Ramp, Salesforce and Shopify**

These answers draw on three episodes of Office Hours with Boris Cherny, the claude.com series of conversations with technical leaders.

**Which parts of engineering does Ramp give to agents?**
Its entire engineering lifecycle, according to the episode with CTO Rahul Sengottuvelu and Staff Software Engineer Austin Ray. That means writing code, reviewing it, monitoring production and finding the root cause of incidents. The two also discussed Claude Code setups, loops versus dynamic workflows, and building with future models in mind.

**Why does Ramp not build only for what exists today?**
Sengottuvelu said that work aimed at what is available today might already be too late by the time it ships. Ramp has therefore tried to build for what comes three to six months down the line.

**How does Salesforce measure and control agent work?**
President and CTO Muralidhar Krishnaprasad and Distinguished Architect Richard Pack explained that thousands of Salesforce engineers run teams of agents with Claude Code. The company scores "effective output" over lines of code, and the two credited guardrails with letting it ship faster with fewer bugs.

**What does Shopify's CTO see as the main benefit of Claude?**
For Mikhail Parakhin, the real payoff is doing what wasn't possible before. He cited a problem he had chased for seven years and finally solved, saying: "I cannot solve it without the model, but the model cannot solve it without me either."

**Does Parakhin have a rule for AI spending?**
Yes. He uses cheaper models to save money on production and invests in development. His episode also covers how Shopify built a prediction system meant to help merchants be more successful.